Marek is a solo developer maintaining an inventory app. Building a feature well, he says, takes three different minds: someone who knows the old code, someone who plans the change, and someone who checks it. He has only himself.

The Feature Dev plugin in the Claude marketplace deploys three specialized agents, each covering one of those roles. The first, code-explorer, traces execution paths and maps architecture layers so that existing patterns are understood. The second, code-architect, proposes several implementation approaches along with their trade-offs. The third, code-reviewer, looks for bugs, security issues and convention violations, and scores its findings by confidence. Marek invokes the plugin with `/feature-dev` and a description of what he wants built, and these agents do the exploration, design and review parts of its 7-phase workflow.